The backend of a meal-delivery app starts an agent session whenever a customer disputes an order. The company hosts the agent service itself, and the backend developer has asked the infrastructure team for "the key to the model" so that his code can get going.

He is asking for the wrong secret. With self-hosted Claude Managed Agents, applications are your own code and scripts, and they reach your server through the SDK or the `ant` CLI. They hold the server API key, which setup generates and which authenticates requests to your server. The key to the model is a separate item called the inference credential. The server holds it and uses it for its own model calls to the inference provider, and applications don't need it. The backend sends its request with the server API key, and the server runs the agent loop and calls the model.